To set up a new Managed Agent from scratch with guidance, a developer can launch an interview-driven walkthrough in Claude Code by running:

```
/claude-api managed-agents-onboard
```

The command relies on a skill that Claude Code includes by default and that supplies Claude with detailed, current reference material on building with Claude Managed Agents. Anthropic highly recommends this skill, named `/claude-api`, for setup best practices.